# Plugins in Claude: what they contain and where they come from

A plugin in Claude is a package built around a job role. It gathers the skills for that role's recurring workflows and the connectors that link Claude to outside tools, so that both arrive together. On the inside, a plugin is a folder of plain-text instruction files, and reading those files shows exactly what each skill will do when it runs.

Anthropic publishes pre-built plugins for roles like Sales, Finance, Legal, and Marketing. Each one carries skills for the common workflows of its role. As shipped, those skills are generic templates that know nothing about a particular team. Customizing the plugin rewrites them with the team's own tools, standards, and reference material. The skills stay the same skills, but their output then matches the way the team works. If none of the pre-built plugins covers a workflow, the alternative is to build a plugin from scratch.

Whether you may change a plugin depends on its origin:

| Origin | Can you edit it? |
|---|---|
| Anthropic's pre-built set | Yes |
| A plugin you added or built | Yes |
| A plugin your organization provisions and manages | No |
| A plugin a teammate shared with you | No |

Plugins are not the only home for skills and connectors, since both also exist independently. A standalone skill that you add to Claude is available in every session, whether or not a plugin is involved.